Listing the Slack channels and workspaces that a Bundle is attached to requires saying which Bundle you mean. In the Anthropic Terraform provider (public beta), you do that with the Bundle's identifier, a String that begins with the prefix `capp_`. The `anthropic_beta_claude_tag_bundle_targets` data source takes this value in `bundle_id`, and no other argument of the data source is required.

```hcl
data "anthropic_beta_claude_tag_bundle_targets" "one_bundle" {
  bundle_id = "capp_..." # the Bundle's identifier
}
```